# How to upload a Claude desktop extension for your organization

These steps apply to Claude Team and Enterprise plans. A desktop extension is a local MCP server that members install in Claude Desktop.

**Before you start**

- You must be an Owner. On Enterprise plans, a member whose custom role sets **Libraries** to **Can manage** can also upload.
- The `name` in the extension's `manifest.json` needs to be unique.

**Upload the file**

1. Open **Organization settings > Connectors**. The path **Organization settings > Plugins > Connectors** works too.
2. Look at the **Allowed extensions** row. If **Upload desktop extension** appears beside **Add desktop extensions**, select it. If it doesn't, select **Add**, then **Custom**, then **Desktop**.
3. Pick the `.mcpb` or `.dxt` file. Claude confirms with **Extension uploaded.**

Claude adds the extension to your organization's connectors, and it is only for your organization. Uploading doesn't install it for anyone; members install it themselves.

**Check the allowlist**

The allowlist is the setting that limits which extensions members can install. While it is off, members can already find your upload in the Claude Desktop directory. When it is on, the extension has to be added to the list:

1. In **Organization settings > Connectors**, open the three-dot menu on the extension's row and select **See details**.
2. Select **Add to your team**. The message **Extension added to allowlist.** appears.

Once the extension is available, tell members to install it from the directory in Claude Desktop.